**Q: I planned a whole feature in a claude.ai chat and now want Claude Code to build it. Can I bring the chat over, and do I lose the original?**

In Claude Desktop, right-click the chat in the sidebar's list of chats and select **Move to Claude Code**. If the move succeeds, a new local session opens in the Code tab and the original chat is archived. To restore it, select **Move back to Chat** in the session menu; the Code session remains after you do.

This option is rolling out gradually, so you may not see it yet. Claude Code also saves a copy of the chat on your computer, and deleting the chat leaves that copy in place.